With half an hour before a team demo, a product manager wants to see a chat-based data analyst working on his laptop, and he worries he will first have to sign up for several outside services. For the assistant-ui quickstart in Anthropic's claude-quickstarts repository, a spreadsheet analyst built on Claude Managed Agents, the only credential is Anthropic auth. No third-party credentials are needed.

He starts the app with:

```
npm run dev
```

Then he opens `localhost:3000` and drags the included file `sample_data/sales.csv` into the chat. After he asks a question about the data, the analyst proposes shell commands to answer it, and he approves each one inline before it runs. The commands execute in the Managed Agents session's sandbox, where `bash` with pandas is available.